**Traditional automation platforms and CodeWords compared**

Anthropic's case study of CodeWords, the conversational workflow automation platform that Agemo built on the Claude Platform, contrasts it with earlier automation tools.

| Question | Traditional platforms | CodeWords |
|---|---|---|
| What does the user do? | Thinks like a programmer, manually mapping logic flows and error handling | Describes the automation in plain language |
| What knowledge is expected? | Significant technical knowledge | Designed for non-technical users |

Agemo co-founder Aymeric Zhuo counted visual tools as part of the problem. In his words, automation "still requires a technical mindset and has a high barrier to entry even with visual no-code builders."

The study lists a further need: systems that improve over time without technical intervention. It says that Cody, the Claude-powered AI workflow builder in CodeWords, self-improves through continuous learning as it orchestrates new workflows and writes code that adheres to CodeWords' rules and standards. CodeWords also examines how the product is used and proposes updates to its own context.

Infrastructure is another feature that Agemo stresses. Co-founder Osman Ramadan said the environment was built for large language models from the beginning, with the models treated as stakeholders in the infrastructure. By his account, this lets the team concentrate on increasing intelligence instead of on model-specific plumbing.

The conversational approach extends to complex scenarios. One example is a multi-source knowledge aggregator that answers support tickets directly in Slack by drawing on Jira, internal documentation, Salesforce and Supabase.